Context behind an instruction, meaning an explanation of why it matters, gives Claude more information about a developer's goals. Current Claude models, including Claude 4.6 and later models and Claude Haiku 4.5, can generalize from the explanation, which helps them deliver more targeted responses. The bare rule "NEVER use ellipses" is less effective than this version:

```text
Your response will be read aloud by a text-to-speech engine, so never use ellipses since the text-to-speech engine will not know how to pronounce them.
```